A developer who wants individual, uncompressed video frames from a Zoom Video SDK session on Windows, in order to process them with custom code, can start from a C++ example that captures frames in YUV420 format. It explains the frame layout, defines a class that receives frames, and shows a delegate that subscribes to each user's video. That example is titled "Raw Video Capture" and ships with the partner-built Zoom plugin in the anthropics/knowledge-work-plugins repository on GitHub.